**Asking Claude about GitLab issues, merge requests and pipelines from a channel**

A team may want to ask Claude in a channel whether a pipeline passed, have it review a merge request and leave comments, work with issues, or look at the files in a repository. In Claude Tag, all of this becomes possible by connecting GitLab. Claude does the work with GitLab API requests, and only in channels where the GitLab connector applies.